For consistent naming, one sample standard in Anthropic's plugin-dev plugin assigns a case style to each kind of identifier: UPPER_SNAKE_CASE to constants, PascalCase to classes and kebab-case to file names for modules. Only variables differ by language, with snake_case in Python and camelCase in JavaScript, while functions get camelCase names formed as descriptive verb-noun pairs. The conventions come from the `code-standards` skill of the fictional `code-quality` plugin, the standard plugin example in anthropics/claude-plugins-official.